**The host's skill file cache in SEP-2640**

A skill file cache is recommended by SEP-2640, the MCP Skills Extension proposal created 2026-04-23 (status Final): hosts SHOULD cache the skill files they retrieve. Digests, the SHA-256 hashes published per file in a skill's entry, make validation cheap. When a cached file's digest matches the current entry, the host can serve it without another fetch, and when it does not match, the file must be fetched again. One warning applies: a cached copy is only as trustworthy as the host's certainty that its bytes are unchanged since verification.